# Worked example: the cost of idle sessions on a Claude Code self-hosted runner

An operator of a Claude Code self-hosted environment (public beta, Team and Enterprise plans) wants to know what idle sessions have cost. The answer is split across two metrics. The runner, which executes cloud sessions on the operator's hosts, reports `claude_code_self_hosted_runner_session_idle_seconds`, and each session's Claude Code process reports `claude_code_cost_usage_total`.

**First attempt.** The operator joins the two on `session_id` and gets an empty result. On port 9464, the `session_id` label on Claude Code metrics holds Claude Code's own `session.id`, and no runner series matches that value.

**Second attempt.** The right key is `ccr_session_id`. The runner's metric lacks this label, so `label_replace` derives it from the runner's `session_id` by turning the `session_` prefix into `cse_`:

```text
sum by (ccr_session_id) (claude_code_cost_usage_total)
and on (ccr_session_id)
label_replace(
  claude_code_self_hosted_runner_session_idle_seconds > 600,
  "ccr_session_id", "cse_$1", "session_id", "session_(.*)"
)
```

**Reading the output.** One result comes back for each session that has been idle for over ten minutes, which is the `> 600` seconds in the filter. Each value is the cost in US dollars that the session's Claude Code process has counted so far.

**Reusing the query.** It works whatever `--capacity` the runner uses. Substituting a different metric name for `claude_code_cost_usage_total` joins another Claude Code metric to the same idle sessions.

**If the key is missing.** When Claude Code metrics show no `ccr_session_id` label at all, confirm that `OTEL_METRICS_INCLUDE_SESSION_ID` isn't set to `false`.